**A download that starts and ends in one browser call (Claude Messages API)**

One tool result can say only one thing about each download: the `state_changes` array of a Claude Messages API `browser_state` block allows at most one entry per `download_id` in a result. A file that both began and finished downloading within a single browser toolset call is therefore reported by its finish alone, without `download_started`. A download that spans calls is linked by repeating the identifier its start entry used. Either way, the finish entry has the type `download_completed`.

```json
"state_changes": [
  {"type": "download_completed", "download_id": "quick-1", "url": "https://example.com/logo.png"}
]
```